Operators who have run MCP deployments with pre-registered clients, software statements, Client ID Metadata Documents, or Dynamic Client Registration have practical experience of how clients are identified and registered. That experience has a home in the Authorization Interest Group of the Model Context Protocol, whose charter places it in scope under the label client identity and registration.